`aiven-postgresql` is a skill included in the Aiven plugin for Claude. It covers fully managed, open-source PostgreSQL on Aiven. Its description lists seven clouds where the database can run: AWS, Google Cloud, Azure, DigitalOcean, OVHcloud, UpCloud and Oracle Cloud. It also names one further option, labeled BYOC, in which PostgreSQL runs in the customer's own cloud account.